**Request-level `cache_control`: location, lifetime and slot cost**

`cache_control`, when written as a top-level field of a Claude API request beside `system` and `messages`, enables automatic prompt caching. No content block carries a marker in this mode. The cache entry has a 5-minute TTL (time to live) by default, and the field accepts `ttl: "1h"` for the 1-hour TTL. The resulting breakpoint takes one of the 4 breakpoint slots that a request has. Models and platforms without automatic caching reject the field.

```json
"cache_control": {"type": "ephemeral", "ttl": "1h"}
```